Installers who work for a rooftop solar company write site notes in Spanish, Hindi and Arabic. The company reaches Claude through Claude Platform on AWS and has two jobs in mind: turning a single note into an English summary, and running an agent over a whole project's notes. The lead developer has sketched a second account on another platform for the agent, just in case.

Language coverage gives no reason for that second account. Claude Platform on AWS provides multilingual support for all Claude models through both the Messages API and Managed Agents, and it is always on in both. Summaries can use the Messages API and the agent can use Managed Agents. Hindi and Arabic notes should be submitted in their native scripts rather than transliterated. Amazon Bedrock is a separate platform, where only the Messages API is listed for multilingual support.